A use-or-delete question in the Claude for Outlook chat pane means the add-in found a guide that it recognizes as this user's; neither answer causes mail to be read. A Settings notice that text in the field is not being sent means ownership could not be established, for instance after edits to the Voice pattern or Notes lines. Removing enough labelled lines changes that, because the leftover text is then treated as user-written and goes out with chat requests. All three cases concern a writing style guide that an earlier version of this Claude for M365 add-in built without asking.